Consider a Cloud Run service deployed in both staging and production, with each deployment exchanging a Google identity token for a Claude API access token through Workload Identity Federation (WIF). If the two deployments depended on one shared rule, revoking it would affect both. Independent revocation comes from adding a separate Anthropic federation rule for each environment. The **Connect workload** wizard on the Workload identity page of the Claude Console creates federation rules, and the same values can be sent to the Admin API.